Fractions adding up to 1.0 against a per-account value are how weights are written when holdings are saved for portfolio analytics, and a single account never combines such weights with market values. If building the portfolio calls for a number that the Step 1 data pull didn't collect, Claude is instructed to ask the advisor and not supply one itself. These construction rules come from the portfolio-rebalance-review skill in Claude for Financial Advisors, Anthropic's plugin for advisors.